**Is it fine to copy my whole `.env` file into the sandbox?**

*The task needs one token, but bringing everything over is easier. Claude Managed Agents, networking type `unrestricted`.*

Don't do it. With `unrestricted` networking in a Managed Agents (beta) cloud environment, anything inside the sandbox can leave it. That covers files, tool outputs, and every credential or secret you placed there, so each extra line of that file is something that could be sent to an outside host.

Keep secrets and sensitive files out of such a sandbox, and give the agent only the credentials the task requires. A Claude API key or access token should never be among them, in any environment. If the destinations can be listed ahead of time, switch to `limited` networking.